Amazon Bedrock is the route through which Smartsheet, the work management company, runs Claude. Ravi Soin, Smartsheet's Chief Information & Security Officer, explained the choice: "Routing through Amazon Bedrock meant Claude inherited our existing controls: auditability, data residency, and the access policy as code our enterprise customers already rely on." He said this was what made a company-wide rollout something Smartsheet could stand behind.